**Why does my Admin API key not work when I call the federation issuer endpoints in the Claude API?**

The federation issuer endpoints under `/v1/organizations/federation_issuers` do not accept Admin API keys. Every one of them (create, list, get, update and archive) requires an OAuth access token carrying the `org:admin` scope. There are two ways to obtain such a token. The first is to log in with this command:

```
ant auth login --scope org:admin
```

The second is to get the token through a workload identity federation (WIF) rule. Anthropic's guide "Manage WIF with the Admin API" is the reference that these endpoints point to.